**Setting an organization row overrides repository settings in Claude Code Review**

**Review runs** on a GitHub organization's row in Claude Code Review, which controls when pull requests get reviewed, applies to every repository in that organization each time an admin sets it. Repositories that had been configured individually take the selected option as well. There is one exception: a repository that was turned off on its own row stays off. The row is in the **Repositories** table under **Organization settings > Claude Ship** on claude.ai.